Claude Slides may respond differently depending on how much a request for a deck contains. Given a lot of information, Claude may get straight to work on the slides. Given a shorter request, Claude may first ask a few questions, or it may share a short outline for you to respond to before it builds the deck.